If the model is suddenly offered desktop tools that your driver never implemented, check whether the subclass has a hook around its calls. In the Anthropic TypeScript SDK's beta `computer_toolset_20260801`, such a hook makes the toolset treat all tools as served. The remedy is to list each unserved tool in the `configs` option with `enabled: false`. The trigger is an override of the `execute` method on `BetaAbstractComputerToolset20260801`.

```ts
import type { BetaComputerToolsetOptions } from '@anthropic-ai/sdk/helpers/beta/toolsets';

const options: BetaComputerToolsetOptions = {
  confirm, // your approval callback
  configs: { zoom: { enabled: false } }, // add an entry per unserved tool
};
```